Code that guarantees a tool call by naming one specific tool stops working once a fixed thinking budget is added to the same Claude API request. The same goes for code that demands some tool with the value `any`. Both count as forced tool use, which extended thinking (thinking type `"enabled"` plus `budget_tokens`, a deprecated setting for earlier Claude models) doesn't allow. The response is a 400 `invalid_request_error` reading `Thinking may not be enabled when tool_choice forces tool use.` The parameter at fault is `tool_choice`, and its permitted values alongside extended thinking are `auto` and `none`.